Writing the loop for a Claude desktop agent is optional in Python and TypeScript. The SDK can run it, along with the approval callback that you hand over. Your part is the driver: begin with one that a partner provides, or write your own in either language. This arrangement is the computer toolset class in the SDKs, which is in beta and targets the `computer_toolset_20260801` version of the computer use tool.